About a twelfth of the cost and far better accuracy separated the two ways Anthropic gave a CSV to Claude Sonnet 5, with prompt caching used in neither. Checked against answers that pandas computed for 25 aggregate questions, the pasted-table run scored 7 and cost $5.01, while the other run scored all 25 and cost $0.40. Claude Opus 5 behaved along the same lines. The winning setup uploaded the file with the Files API and let the model query it through code execution.